Lena runs a deployment agent in auto mode and has code that knows whether a lookup hit the staging or the production environment. She wants that knowledge to reach the component that judges permissions, and her first draft forwards the tool's raw response.

The TypeScript Claude Agent SDK provides `classifierContext` in a `PostToolUse` hook's output: a short note about the tool call's result for the auto mode permission classifier. Untrusted tool output should not be copied into it, so Lena replaces the raw response with a sentence of her own:

```typescript
return {
  hookSpecificOutput: {
    hookEventName: "PostToolUse",
    classifierContext: "This lookup ran against the staging environment.",
  },
};
```

Two limits apply. The note is capped at 2000 characters, and all hooks that respond to the same call share that cap. It is also honored on synchronous hook responses only.